**Prompt caching on Claude Mythos 5.1: what do writes and reads cost?**

There are three rates, each per million tokens:

| Operation | Price |
| :---- | :---- |
| 5-minute cache write | $12.50 |
| 1-hour cache write | $20 |
| Cache read | $0.25 |

For comparison, ordinary input on Claude Mythos 5.1 is $10 per million tokens. Writing to the cache therefore costs more than sending plain input, and the 1-hour write is double the base rate. Reading from the cache is far cheaper: $0.25 is 2.5% of the base input price. That read price belongs to Claude Mythos 5.1, and other Claude models can have different ones, so don't reuse it across your whole lineup.